A test engineer is writing checks around a Terraform module and asks whether she can treat the documented lists of plugin marketplace values as complete. For three attributes of the `anthropic_beta_plugin_marketplace` data source in the Anthropic Terraform provider (public beta), she cannot: a value that the API does not yet name is returned as stored.

The rule covers `default_installation_preference` (named values `required`, `auto_install`, `available`, `not_available`), `source` (`manual`, `github`, `gitlab`, `public_git`, `directory`) and `sync_status` (`success`, `in_progress`, `failed_content`, `failed_transient`, `failed_auth`, `failed_limits`). These describe, in order, the organization-wide setting for Plugins that have none of their own, where the Plugins come from, and the outcome of the most recent synchronization. Her checks need to allow for a string outside those lists, since any of the three attributes can return one.